A grant-writing assistant gives its agent a goal and has the draft checked against it. The app announces "finished" after the first check, and then the draft keeps changing under the user's eyes.

In Claude Managed Agents (beta), a goal that the agent works toward is an outcome, defined with `user.define_outcome`, and its evaluation can take several cycles. Three span events track it. `span.outcome_evaluation_start` marks the start of evaluation. `span.outcome_evaluation_ongoing` is a heartbeat during evaluation. `span.outcome_evaluation_end` marks that one cycle has completed.

The app's mistake is treating every end event as final. A `needs_revision` result means that another cycle follows, so the interface should keep showing work in progress. The terminal results are `satisfied`, `max_iterations_reached`, `failed` and `interrupted`. Only those four should close the progress view, each with its own label.